`gmail.googleapis.com` is the host where Claude Desktop reads a Gmail attachment. It is separate from `gmailmcp.googleapis.com`, which is the host of Google's Gmail MCP server. For Claude to open attachments in Claude Desktop 19.56994.0 or later on third-party inference, with Gmail configured as a managed MCP server, users' devices must be allowed outbound HTTPS access to both hosts.